A research informatics engineer maintains the lab's electronic notebook and a home-built sample-tracking system. Scientists want their AI assistant to pull records from both, and she wonders whether it would then see projects its user cannot open.

Claude Science is MCP-native, meaning it works with Model Context Protocol servers. Anthropic says any MCP server connects, and gives Benchling, an internal LIMS, a data warehouse, and a ticketing system as examples. Skills can also wrap internal APIs, so the lab's own tools become first-class.

On access, connectors authenticate as the end user and respect entitlements at the project and folder level. The agent therefore sees only what the scientist already has access to. A folder closed to a given scientist stays closed to the agent working through that scientist's connector.